Clarifying questions in Claude Cowork, which Claude asks to resolve ambiguities about a task before starting it, are mostly easy to answer. Claude typically presents a couple of options, and the user clicks the one that fits. The options are not the only way to reply: if none of them fit, the user can answer in their own words instead.